# Finding a Messages request's prompt and response in a trace

To read what was sent to Claude and what came back for a Messages API request, use the Full content mode, which adds prompts and responses to OpenTelemetry spans. Then open the `anthropic.messages.create` server span that the Claude API emits. The response is stored in `gen_ai.output.messages`, the messages from the request are in `gen_ai.input.messages`, and the system prompt is in `gen_ai.system_instructions`.